**Data model note: what a Sign in with Claude integration keeps, and until when**

A site that offers Sign in with Claude (beta) holds data with very different lifetimes, and the schema should reflect each one.

*Values for a single linking attempt.* When a logged-in user adds Claude as a login method, the form contains the account's ID. On arrival, the server proceeds only if that ID matches the account logged in to this browser's session. It then stores the session's account ID on the server next to `state`, `nonce` and the code verifier. That stored ID is read again before the code is exchanged for an ID token: if the session now belongs to another account, or to nobody, the server redirects to an error page and leaves the code unexchanged. The four values are deleted once the account is linked or an error is shown.

*Sign-In Data.* Name and email address are examples. Under Section 2 of the Linked Identity Terms, they must be deleted within 30 days after the user's account with you closes, or when the user asks. The exception is a law that requires you to retain them.

*A second login method.* Reserve room for one on every account. Access through Claude can end in two ways: some members of Claude Enterprise organizations can't sign in with Claude even after registering with it, and a person who deletes their Claude account can't use it anymore.

*What you won't receive.* Anthropic sends no notification when a Claude account is deleted, so no job can be triggered by that event. You choose how your product treats the person's account afterward.